Marta, a sales enablement lead at a company on Claude Enterprise, built a set of instructions that makes Claude draft proposals in the house format. She wants every rep to have it, yet she finds no "Share" button anywhere on it. What she built is a custom skill, and the missing button comes down to an organization setting. In Claude Team and Enterprise organizations, the toggles named Share with organization and Share with groups are both off until someone changes them. The "Share" button shows up on a skill only once an owner opens Organization settings > Skills and enables at least one of the sharing toggles. Marta can't fix this from her own account unless she is an owner, so she asks the organization owner to turn one on.